**Q: First time contributing an example to Anthropic's TypeScript SDK. Which model name should I put in it, and is Bedrock any different?**

Use a current model ID, or the generated constant for one. That is what the CLAUDE.md contributor file of anthropics/anthropic-sdk-typescript asks of examples, as one of the rules the Claude SDKs share. The repository's README, for instance, sets the model this way:

```js
model: 'claude-opus-5-6',
```

Bedrock is different. A Bedrock example uses an inference-profile model ID, which you can recognize by its prefix: either `global.` or a regional prefix such as `us.`. An example written for the Bedrock platform client should carry one of those prefixes on its model ID.